# Questions about `StrictHostKeyChecking` and Claude Desktop SSH sessions

Claude Desktop connects to SSH remote session hosts with either the device's OpenSSH client or its built-in SSH client. The SSH option `StrictHostKeyChecking` has different effects on the two.

**Does `StrictHostKeyChecking no` let a changed key through with the OpenSSH client?**
No. A key that doesn't match the one on record is refused whatever value the host's entry gives that option. The exception is a different SSH setting that applies to the host and turns the check off, for example `NoHostAuthenticationForLocalhost yes` for a host on a loopback address.

**Can administrators stop the "trust this key" question?**
With the OpenSSH client, yes. Distribute host keys in the system-wide `known_hosts` file, such as `/etc/ssh/ssh_known_hosts`, or distribute a host certificate authority. Then set `StrictHostKeyChecking yes`, for example under `Host *`, in the system-wide configuration file, such as `/etc/ssh/ssh_config`. The file also affects other uses of the client, including `git` over SSH. Users can override the setting, and a key in a user's own `known_hosts` file is still accepted.

**When does the built-in client skip the key check?**
It connects without checking when all three conditions hold for the host's entry:

1. `StrictHostKeyChecking` is `no`.
2. `UserKnownHostsFile` is `none` or `/dev/null`.
3. `RevokedHostKeys` isn't set.

For such a host the app shows no password or one-time code prompt, which leaves a key or the SSH agent as the ways to sign in.

**Are `ProxyCommand` hosts exempt with the built-in client?**
Not in Claude Desktop 2.9939.0 or later, where they're checked like directly reached hosts. In versions before 2.9939.0, the built-in client skipped host key verification for them.